**Q: We run a batch of commands in parallel through srt's MXC backend, and file reads and writes on the host sometimes hang for a few seconds. Has anyone else seen this?**

It matches a known limitation. The README of the Anthropic Sandbox Runtime (srt) states that, with the MXC backend on Windows, host file I/O can stall for several seconds while several sandboxed commands run at once.

The stated condition is concurrency, and the stall affects file I/O on the host. The MXC backend, enabled with `windows.backend: 'mxc'`, is marked experimental. The default value of `windows.backend` is `'srt-win'`, and srt never switches from one backend to the other on its own.